A developer at a robotics startup uses code to decide which Slack channels get Claude's firmware-repository access. Colleagues used to add or remove that access by hand, and once someone deleted the whole package.

Claude Tag read-only mode protects these placements. The package is a Claude Tag Bundle, which holds items like repositories and credentials. For any Bundle other than the on-call Bundle and a channel's own Bundle, the mode refuses manual attaching or detaching on a channel, group direct message, or workspace. It also refuses deleting the Bundle while it's attached to one of those three.

A gap remains: attaching or detaching the Bundle anywhere else, such as on the Slack defaults (Claude Tag's **Slack** page in claude.ai), is allowed and can affect what Claude can use in a channel. The Claude Tag API is a beta for Claude Enterprise organizations only.